A music-streaming company's developer is adding a status column to a transcript browser and wants one value to read "encryption key problem." She searches the API's responses for a field or message that says so, and she considers treating `not_captured` as the marker.

The Compliance API offers no such marker for local sessions, which run on users' machines. When an organization's customer-managed encryption key is unusable, the messages endpoint returns the same 503 text as for a passing outage: "Captured content is temporarily unavailable. Try again shortly." An unusable key is never reported as `not_captured`, so that value can't drive the column.

Recurrence is the only signal. Count this 503 per organization, and when it keeps coming back for one organization that uses a customer-managed key, label it a suspected key problem and confirm the key's status in your key management service.